**Plugin files that arrive as pointer files**

Suppose a teammate installs a plugin from your git-hosted Claude Code marketplace and finds a pointer file where a data file should be. The cause is Git LFS tracking. The clone that Claude Code makes of a marketplace repository, or of a git-based plugin's repository, never fetches content stored in LFS, so only the pointer reaches the user's machine. To fix it, stop tracking that file with Git LFS, and keep everything else the plugin needs out of LFS as well.